A continuous-improvement engineer is tracing how a diagnosed spindle failure ends up in the next production report, and she wants to find the document that fixes what gets handed from one step to the other.

In the claude-for-manufacturing plugin, part of the GitHub repository anthropics/claude-plugins-official, that document is the downtime record contract, `plugins/claude-for-manufacturing/shared/contracts/downtime-record.md`, at contract version 3. A contract there defines the shape one skill emits and another consumes. This one is emitted by the `breakdown-diagnosis` skill and consumed by the `daily-production-report` skill, which takes it into its downtime log and exceptions. It belongs to Chain 4, breakdown to next report. The plugin's contracts README explains why such files stand apart from either skill: a contract owned by its producer drifts toward whatever the producer found convenient. Each record carries its version:

```yaml
contract_version: 3
```